**An encoded path that a plain `../` search would miss**

Take the path `/memories/%2e%2e%2fsecrets.env`. It has the required `/memories` start and contains no literal `../` or `..\\`, yet it holds `%2e%2e%2f`, a URL-encoded traversal sequence that deserves the same suspicion. A path lacking the `/memories` prefix, or containing either literal pattern, should be refused too. Screening for the prefix, the plain traversal patterns and the encoded form is part of path traversal protection for Claude's memory tool, whose file operations run in your own application.